Kenji, a self-employed music teacher, has Claude working through his QuickBooks transactions the week before taxes are due. A long run of proposed categories comes up, and he is tempted to approve them all unread. He also wants to settle how a new piano should be treated on his return.

Intuit QuickBooks in Claude, the plugin that categorizes transactions and reconciles accounts in QuickBooks, comes with a clear caution: Claude can make mistakes. Kenji should check each change before he approves it. When Claude proposes one, he can review it and select "Allow once" if it is right or "Decline" if it is not. The piano question is a tax decision, and financial or tax decisions are ones to discuss with a qualified accountant. Claude can do the bookkeeping legwork while Kenji reviews it and his accountant advises on the return.